**My understanding is that claude-for-manufacturing won't treat a supplier's silence on quality clauses as acceptance. Have I got that right?**

Yes. On the supplier bid record in the plugin's supplier-bid contract, `quality_clause_acceptance` is a required enum with the values `accepted_all`, `accepted_with_exceptions` and `not_stated`, and `not_stated` is never read as accepted. Two required lists hold the detail. `clause_exceptions` names each clause the supplier excepted, with their words, and it is empty only under `accepted_all`. `exceptions` holds every other exclusion or assumption the supplier listed, verbatim, and an empty list there means the supplier listed none.